**Q: I was looking for `ant agents` and `ant sessions`, but every example I find spells them differently. Where do they live?**

They live under the `beta:` prefix. The `ant` CLI for the Claude API puts resources that are in beta into that namespace, and these include agents, sessions, deployments and environments. A colon joins the prefix to the resource, and another colon reaches a nested resource:

```bash
ant beta:agents retrieve --agent-id agent_01...
ant beta:sessions:events list --session-id session_01...
```

In the second line, `events` is nested under `sessions`, and `list` is the action, separated by a space. Those four names aren't necessarily the whole beta set, so run `ant --help` for the full resource list.